Code that parses a retrieved Claude Code or Cowork session should not expect to find Claude's thinking or the definitions of the tools in use. Switching from a session on a user's machine to one in the cloud does not change this. Both the local and remote session endpoints of the Compliance API return transcripts that exclude thinking blocks and tool definitions.